Suppose a project assistant, after a model upgrade from Claude Opus 5.5, gives terser answers, reads more during research, and sometimes calls tools with no plan announced first. These are known shifts in Claude Opus 5.6, and the place to adjust them is the prompt. A fourth behavior shows up in scheduling questions: Claude Opus 5.6 usually estimates time as though it were the one working. When staff will carry out the tasks, state that in the prompt.